Finding 1 piece of text evidence instead of 3 is a legitimate way to adjust an assignment for below-level students, as long as they are still doing the same type of task. Fewer required examples is acceptable, while a change to another task type is not. This conditional allowance is listed under rule R4, below-level scaffolds, in `references/ela.md`, the English language arts file of Anthropic's `k12-lesson-differentiation` skill.